How does Anthropic learn to trust tokens from one particular AWS account? A developer building a tide-and-surf report writer assumes she must export AWS signing keys and paste them somewhere by hand.

She only has to register a URL. In Workload Identity Federation, where an AWS workload exchanges an STS-issued OIDC token for Claude API access, the federation issuer records where tokens come from. For AWS STS, `issuer_url` is the account's own STS issuer URL, which is unique to that AWS account. The URL exposes a public JWKS endpoint (a published set of keys), so the issuer uses discovery mode:

```json
{
  "name": "aws-sts",
  "issuer_url": "https://<uuid>.tokens.sts.global.api.aws",
  "jwks": { "type": "discovery" }
}
```

She replaces the placeholder with the value from **Get Token Issuer URL** on her account's **IAM > Account settings** page.